Cursor-driven incremental reads consume the Activity Feed of Anthropic's Compliance API by persisting a cursor from one response and sending it with the next request. Choose this pattern over window polling when you want the lowest latency between an activity occurring and your pipeline ingesting it, when you want to avoid re-reading pages you have already drained, and when you have durable storage that keeps the cursor between runs.